**What happens when the per-message effort beta header is missing**

A Claude API request that puts `output_config.effort` on a `system` message is using per-message effort, a beta that requires the header value `mid-conversation-output-config-2026-07-01`. If the header is left off, the request is rejected with status 400, and the message identifies the system message by its index in `messages`. With `N` standing for that index, the error reads `messages.N.output_config: Extra inputs are not permitted`.